**Q: New to dictating prompts in Claude. I assumed the audio file gets attached to the chat forever. Also, I opted out of sharing my chats to improve Claude. Does talking get around that?**

Neither worry applies by default. When you use Claude voice mode or dictation, your speech is turned into text, the recording is deleted, and only the text goes into your chat history. Anthropic doesn't hold on to the audio unless you separately choose to share voice recordings, an opt-in setting in Claude for iOS and Android.

The transcribed text follows the same privacy settings as any other chat. Your choice not to share chats to improve Claude still holds for what you spoke.